**Briefing: the cwc-workshops repository and three of its workshops**

Anthropic publishes the materials from its Code with Claude workshops in the GitHub repository anthropics/cwc-workshops. The license is the Apache License 2.0. Anyone planning to use the code should know that the repository is not maintained and does not accept contributions. Each workshop has its own directory, and three of them are summarized here.

*Building Blocks* (`building-blocks/`) works against the plain Messages API. It contains six short Python programs, each devoted to one feature of the Claude developer platform:

1. code execution with the Files API
2. programmatic tool calling
3. tool search
4. the advisor tool
5. effort
6. the memory tool with context editing

Every file has a single line to change before running it again, which lets participants follow along on a laptop.

*Picking the Right Model* (`rightmodel/`) relies on a Claude Code skill. The skill audits an LLM eval suite, meaning a set of tests that score a model's output, and then sweeps that suite across models and inference parameters. The parameters named are extended thinking and effort, and the goal is the configuration with the best quality per dollar and quality per second.

*How We Claude Code* (`how-we-claude-code/`) walks through an AI-assisted product workflow in three phases. An interview leads to a spec. Four divergent design explorations follow, written as static HTML. The last phase is a Vite + React app whose components emit a machine-readable DOM contract, so that an agent or a CI (continuous integration) system can verify them at runtime.